`.appAttest(clientID:)` is the recommended authentication mode of Claude for Foundation Models, a beta Swift package for using Claude through Apple's Foundation Models framework on the OS 27 betas. With it, each install of the app proves through App Attest that it is a genuine, unmodified copy. Usage bills to your workspace, the app ships no key, and no developer backend is needed. The mode works in development and in production, but it requires a physical device. The client ID comes from registering the app in the Anthropic console.

```swift
ClaudeLanguageModel(name: .sonnet5, auth: .appAttest(clientID: "clid_..."))
```